`claude_*_viewed` names a family of activity types, such as `claude_chat_viewed`, in the Activity Feed of Anthropic's Compliance API. How many of them appear follows each app's loading pattern. For that reason, a stretch of time that has chat messages but no `claude_chat_viewed` activities does not by itself mean data is missing. To judge completeness, rely on the paginated traversal and on the overlap or reconciliation pass used with window polling, the pattern that reads windows bounded by `created_at.gte` and `created_at.lt`.